**When the readiness check reports `virtiofsd` as missing**

A readiness check run before installation can flag `virtiofsd` as missing on an Ubuntu device. For an offline install of Claude Desktop on third-party (3P), that result doesn't have to be fixed, because Claude's virtual machine falls back to a copy that comes inside the package when the device has none. This exception belongs to the offline Linux `.deb`. The QEMU and UEFI firmware packages for tasks still have to come from the device's package mirror.